**I'm new to Zoom's event subscriptions and I've been searching for ages. Surely there's one standard `wss://` address that everybody connects to, and I'm just missing it?**

You aren't missing it, because no such address exists. The WebSockets troubleshooting guide in the partner-built Zoom plugin for Claude says there is no generic `wss://...` endpoint for Zoom WebSockets that works for everyone.

The reason, according to the guide, is that your connection is parameterized by two things: your subscription, identified by its `subscriptionId`, and an access token. Both belong to your own setup, so the connection details follow from your subscription and token rather than from a single shared URL. The guide lists this search for a universal endpoint as the first of its common issues.